**Q: How do I keep every agent to our vendors' documentation sites only? And will that also stop searches about other things from going out? Running Claude Managed Agents self-hosted.**

For the first part, add `web_tools.allowed_domains` to the server's settings and apply the change. It limits all agents on the server to the domains you list, subdomains included.

For the second part, no. Domain lists don't limit search queries, so each `web_search` query still goes to the search service that your inference provider uses, and it can carry text from the session. If queries have to stay under your control, provide web access through your own MCP server instead.

Adding the setting also turns on web tools, and it can't be combined with `web_tools.blocked_domains`.